**Q: A teammate says a classifier refusal from Claude Fable 5.2 is a dead end and all we can do is show an error. True?**

Your teammate is missing an option. An application built on Claude Fable 5.2 (`claude-fable-5-2`) can handle classifier refusals with a fallback, which means retrying the request on another Claude model. Claude Platform calls this topic "refusals and fallback."

If you add a fallback, account for how the second model differs. Claude Opus 5.6, for instance, has the same 1M-token context window and 128K max output as Claude Fable 5.2. Its base price is $4 input and $20 output per million tokens, compared with $8 and $40, and its default effort on the Claude API is `medium` where Claude Fable 5.2 uses `high`.